Reviewing spend for an airline crew-scheduling assistant, Pavel notices that questions rescued by the backup model carry an extra cost. The assistant sends a long operations manual with every request and relies on Claude's prompt cache, which stores a prompt for reuse.

The cause is a cold cache. When code catches `stop_reason: "refusal"` and resends to a different Claude model, say from `claude-haiku-5-5` to `claude-sonnet-5-5`, the retry starts without the first model's cached prompt. It writes the prompt to the second model's cache, and that write costs money.

Fallback credit is the Claude Platform feature that avoids this cost. It works by redeeming a token, so it applies only on models that return one. Pavel checks whether his models do. If so, he redeems the token; if not, he budgets for the cache write on each retry.